**Q: Agent Skill that edits .docx XML. Where does the validation script go in the workflow?**

Put it directly after the edit, and make the rebuild conditional on a pass. For a Skill with code, the feedback loop is edit, validate, fix, validate again:

```markdown
1. Make your edits to `word/document.xml`
2. **Validate immediately**: `python ooxml/scripts/validate.py unpacked_dir/`
3. If validation fails:
   - Review the error message carefully
   - Fix the issues in the XML
   - Run validation again
4. **Only proceed when validation passes**
5. Rebuild: `python ooxml/scripts/pack.py unpacked_dir/ output.docx`
6. Test the output document
```

These instructions have Claude run the Python validator on the unpacked directory, read any error, repair the XML and rerun the check. Packing into `output.docx` waits until validation succeeds, and a test of the finished document comes last. Errors get caught early this way.